**Claude Security connector**

The Claude Security connector lets engineers pull up a finding in Claude or in Claude Code, fix it, and resolve it within the same session. Findings are the vulnerabilities that Claude Security reports while scanning a Project's repositories. The connector is one way to link Claude Security with your tools, next to the Claude Security API and webhooks. Claude Security is built into Claude.ai and is available in beta to Claude Enterprise accounts.